**Q: What do I actually gain by becoming a Member of the MCP project? Could I merge things?**

Merge rights are listed for Maintainers, in the areas they own, and are not among the Member privileges. What a Model Context Protocol Member receives is membership in the GitHub organization with triage rights. Issues and pull requests can be assigned to you, and you can use review commands such as `/lgtm`. You are also able to open pull requests on the specification repository, which is something reserved for Members there. Finally, you become eligible to serve as a WG Lead (leading a working group) or an IG Facilitator (facilitating an interest group).